# Two Ways of Printing SDK Strings in the Zoom Plugin's Captions Example

The Windows Meeting SDK captions example in the Zoom plugin, found in the `anthropics/knowledge-work-plugins` repository, logs SDK text by two routes. Caption text is converted to UTF-8 and written to `std::cout`, while language names go directly to the wide stream `std::wcout`.

| | Caption text | Language names |
|---|---|---|
| Typical handler | `onClosedCaptionMsgReceived` | `onLiveTranscriptionMsgError`, `onSpokenLanguageChanged` |
| Input | `const zchar_t* ccMsg` | `ILiveTranscriptionLanguage*` |
| Conversion | `wstringToUtf8` | None |
| Stream | `std::cout` | `std::wcout` |

**The converted route.** The handler for manual closed captions acts only on a non-null `ccMsg`. It prints a UTF-8 copy, while the optional caption callback receives the wide string and the sender's ID:

```cpp
std::wstring wstr(ccMsg);
std::string utf8 = wstringToUtf8(wstr);
std::cout << "[CC] " << utf8 << std::endl;

if (m_onCaption) {
    m_onCaption(wstr, sender_id);
}
```

`wstringToUtf8` is a hand-written helper that encodes one `wchar_t` at a time. It emits one byte for values under 0x80 and two bytes for values under 0x800, using lead `0xC0` and continuation `0x80`. Everything else takes three bytes, made of lead `0xE0` and two `0x80` continuation bytes holding 6 bits each.

**The wide route.** `onLiveTranscriptionMsgError` takes two language pointers, one for the spoken language and one for the target transcript language, and logs each non-null one:

```cpp
std::wcout << L"  Spoken: " << spokenLanguage->GetLanguageName() << std::endl;
std::wcout << L"  Target: " << transcriptLanguage->GetLanguageName() << std::endl;
```

`onSpokenLanguageChanged` reports the new spoken language through the same `GetLanguageName()` method.